A scientist looking for an organized way to learn how to bring AI fluency into research work can find a program built for that purpose on Claude Academy. Its address is academy.claude.com/courses/ai-fluency-for-scientists, and most of its short lessons are exercises done in Claude. The program is named AI Fluency for Scientists, and it is marked as a beta course.